An online retailer already operates a Kubernetes cluster for its storefront and inventory services. A developer there is building an agent that cleans up product catalog files, wants the agent's commands to run inside that cluster, and has started planning the deployment pieces by hand.

The fit is self-hosted sandboxes in Claude Managed Agents, a beta feature in which Claude runs on Anthropic's side while tool calls execute on your own infrastructure. For Kubernetes, the route is the Helm chart for running sandboxes on Kubernetes, so the developer should use that chart.

The Helm chart is also one of three ways to launch one sandbox per session; the other two are a spawn script and the SDK poller. The catalog agent's sessions target a `self_hosted` environment, a work queue where each session waits until a worker claims it.